**Q: How would I even know that I've set effort too high on Claude Fable 5? Nothing is failing.**

Failure isn't the symptom to watch for. Effort governs the balance of intelligence, latency and cost, and two situations call for reducing it on Claude Fable 5. The first is a task that completes but takes longer than necessary, for example a simple rename that arrives correct after a long wait. The second is a matter of preference: you want a quicker, more interactive working style, with short back-and-forth exchanges. In either case, step down a level, such as from `xhigh` to `high` or from `high` to `medium`. Lower effort settings on Claude Fable 5 still perform well.